The alpha/beta/GA model in Kubernetes was the reference that SEP-2596 pointed to when it left "feature maturity tiers" as an open question for the Model Context Protocol (MCP). For extensions, the question now has an answer: they start as Experimental, may advance to Beta, and then become Stable or join the core specification. That answer came from SEP-3392, "Extension Lifecycle", which was created on 2026-09-25 and reached Final status.